**Signing in to a supplier portal mid-task**

Marta, a purchasing clerk, asks Claude to collect open invoices from a supplier portal. The portal wants her password, and she is about to paste it into the chat.

The secure sign-in form is made for this moment. In Claude Desktop on third-party (3P), version 20.3155.0 or later, Claude can show the form in a task when a site needs the user. Marta types her password, or a one-time code, in the form, and Claude Desktop enters it on the site. The app holds what she types only in memory and doesn't send it to Anthropic.

The form is designed to keep the entry out of the conversation with Claude, but it doesn't remove every risk. If the portal displays what Marta entered, Claude may be able to read it. The form needs macOS or Windows and doesn't appear on every site.